Hoping to speed up a slow import, an engineer at a gym franchise proposes minting a separate key for each regional Claude organization and running one worker per key, on the theory that every key brings its own request allowance.

The Compliance API doesn't count that way. Requests are limited to 600 per minute for each parent organization, the organization that the regional ones are linked under. That single budget is shared across every key, every linked organization, and every `/v1/compliance/*` endpoint. Twelve workers with twelve keys still divide the same 600, about 50 each if split evenly.

One group of endpoints is tighter still. The remote session endpoints carry a second request budget on top of the shared limit, while the local session endpoints do not.

The franchise gains more by coordinating its workers against one budget and requesting full Activity Feed pages with `limit=5000`, the maximum, so that each request carries as much as possible.